The mobile client of a genealogy research assistant gives up if no text arrives soon, its backend routes calls through LiteLLM, and long family-history sessions get condensed automatically to keep going. The team is leaving Claude Opus 5.5 for Claude Opus 5.6.

Two Messages API migration steps fit. The first is to show progress and avoid timeouts, and it is needed if you stream summaries, use LiteLLM, or have a client that waits for text. This app meets two of those three conditions. The step covers code coming from Claude Opus 5.5, 5, 4.8, 4.7, 4.6, 4.5, 4.1, Claude Sonnet 5.5, or Claude Sonnet 5.

The second concerns compaction, the feature that condenses those sessions into summaries. Whatever the starting model, leave room for long summaries when using compaction on Claude Opus 5.6.